**Where else can a declined request appear?**

A developer who checks only direct requests for a Claude model's decline leaves four places uncovered. Work submitted in batches can include one, and so can threads, compaction, and Managed Agents. Handling code for Claude Platform should therefore account for each of these features that the application uses. In all four, the thing to recognize is a refusal, the response to a request that the model declined, and how it shows in each is covered under Refusal responses.